The `memo` skill in Anthropic's legal-clinic plugin (anthropics/claude-for-legal) may state a general rule framework as a starting point when it has high confidence in it, provided the framework is explicitly marked unverified and followed by a `[VERIFY: ...]` flag. Its example:

```
*Framework (unverified — confirm for [State]):* Most jurisdictions recognize
an implied warranty of habitability requiring landlords to maintain
conditions fit for human occupation. Breach may give rise to rent withholding,
repair-and-deduct, or rent abatement.
[VERIFY: [State]'s specific elements and remedies]
```